**`parent_organization_member_updated` (Compliance API activity)**

`parent_organization_member_updated` is an activity type returned by `GET /v1/compliance/activities`, the Claude API endpoint that lists compliance activities. It records that a user was granted a parent-organization admin role or had that role changed. The `user_id` string identifies the user whose role was set. The `role` string gives the role that the user now holds on the parent organization, meaning the role after the change. An `action` field, with the value `added`, `role_changed` or `unspecified`, tells a new grant from a change to an existing role.